# Decision guide: Delete file or Delete chat?

One file in a Claude Enterprise organization can exist as several copies, and the Compliance API's two most relevant delete endpoints reach different ones. Both endpoints need a Compliance Access Key with `delete:compliance_user_data`, and both are permanent. Choose by identifying which copy has to go.

| What has to go | Call | Caveat |
| --- | --- | --- |
| A file that Claude gave a user, with a known `claude_file_` ID | Delete file | It removes the file even when another chat or project uses it. A file that is already deleted returns 404. The call works before or after the chat is deleted. |
| Most files that Claude gave a user in one chat (unified Claude experience) | Delete chat | Files used by another chat or project in the organization are kept. Files given before October 8, 2026, can remain however the chat is deleted. |
| The copy inside a chat's session in the cloud | Delete chat | Delete file leaves this copy. The chat delete covers sessions started for the chat, but not sessions that those sessions started. |
| The copy kept for running code, when the file was uploaded to a chat with code execution on | Delete chat, once for each chat that uses the file | Delete file leaves this copy too. |
| An attachment of a project in the new projects experience | Delete file, with the file's current ID | Export the file first if it must be kept. |

The last row concerns projects where `is_coordinated` is `true`. Each save gives such a file a new ID, so fetch the current one from List project attachments. After the delete succeeds, the API stops returning the file and the stored content is then erased, though some content can remain, such as the upload from which the project made its own copy.